Cortex AppSec (Palo Alto Networks) is a plugin for Claude Code that appears in the Claude plugin marketplace. Its marketplace listing describes it this way: "Shift security left in Claude Code with real-time SAST guardrails and supply chain package risk enrichment powered by Cortex AppSec." The listing names two capabilities, the real-time SAST guardrails and the enrichment of supply chain package risk information, and it credits Cortex AppSec as the product behind them.